Tomás is writing a thin wrapper function for his team's admin tooling. The function should fetch one bot identity from their Claude organization, and before he writes its signature he wants to know which inputs it has to accept.

The Claude API's Get Service Account endpoint takes one path parameter, `service_account_id`, a string holding the ID of the service account (a named non-human identity, with an ID starting with `svac_`). It goes directly into the URL:

```
GET /v1/organizations/service_accounts/{service_account_id}
```

The endpoint also accepts an `anthropic-version` header, which is an optional string; a sample value is `2026-10-21`. So Tomás gives his function a required ID argument and an optional version argument. It also needs a credential, which must be an OAuth access token with the `org:admin` scope, because Admin API keys are not accepted here.